**One set of credentials for all threads**

Three subagents that each call a different MCP server need three credentials, and all of them are supplied once, when the session is created. Claude Managed Agents (beta) applies a session's vault credentials to every thread, whichever agent is working in it, so the vaults have to cover every MCP server used across all agents, including servers that only a subagent declares. The parameter that carries them is `vault_ids`, shown here in the Python SDK:

```python
session = client.beta.sessions.create(
    agent=lead_agent.id,
    environment_id=environment.id,
    vault_ids=[vault.id],
)
```